The International Rescue Committee (IRC) built the HTML dashboard for its Burkina Faso health data pilot in the Claude chat. "We didn't even need Claude Code, that's the amazing thing," said Kristy Crabtree, the IRC's global lead of technology for programs, in Anthropic's customer Q&A. She added that once the base HTML file exists, making changes is a quick process done with natural language. The Q&A cites 20 minutes to create HTML dashboards in Claude.